Several designers at Hana's agency never open a terminal. They use Code sessions in Claude Desktop. Hana is about to delete the Claude Code managed settings from all machines as part of a move to the Enterprise Admin Console, and she assumes the designers are unaffected.

They are affected. Once the managed settings are removed from a computer, their rules also stop applying in Code sessions in Claude Desktop, unless a field on the console's **Desktop 3P** pages sets them. On Claude Desktop 19.56994.0 or later, the restrictions in the JSON on the console's **Claude Code** page also keep applying in Code sessions.

Before the removal, Hana should check which old rules a **Desktop 3P** field covers, copy the restrictions into the JSON, and confirm each designer's Claude Desktop version.